# How to verify the HIPAA configuration for Cowork (local mode)

The HIPAA configuration is an organization setting on Claude Enterprise plans for organizations that handle protected health information and have a Business Associate Agreement with Anthropic. It exists in a unified form and an earlier (local mode) form. Cowork (local mode) means Cowork running as a local session in Claude Desktop rather than in the cloud.

Once the Primary Owner has applied either form, the IT or security administrator who manages members' macOS and Windows computers runs a four-step check. One managed computer is enough.

1. **Have an Owner confirm that Cowork is on.** Applying the configuration can switch Cowork off for the organization. The Owner opens **Organization settings > Cowork** (claude.ai/admin-settings/cowork) and makes sure the **Enable for your organization** toggle is on.
2. **Restart Claude Desktop.** Quit the app, then open it again.
3. **Look for the label.** The account menu should show **HIPAA configured**. Members who don't have unified Claude also see the label in the title bar. On a Mac, the title bar's label is visible only with the sidebar open.
4. **Inspect monitoring events.** This step applies only to organizations that use Cowork monitoring. Run a Cowork task and read the events that arrive at your collector. They should contain no prompt text, no model responses, and no tool inputs.

The label in step 3 looks identical under both forms of the configuration, so it can't tell you whether the unified one is in place.